Will marking a response make it longer, slip in invisible characters, or tie it back to the company that requested it? For text from supported Claude models, the answer to all three questions is no. The mark in question is Anthropic's text watermark: no tokens and no hidden characters are added for it, and nothing about the developer or the developer's organization is contained in it.